A supervising analyst signs off on research drafts and asks which errors an AI-written earnings preview has already been told to look for. Phase 6 of the earnings-preview-single skill, in the S&P Global plugin of Anthropic's financial-services repository, lists four cross-checks. First, every segment year-over-year figure must have its actual prior-year row in `segments.csv`; otherwise it is marked "y/y not available". Second, the base dates for stock returns must be identical across tickers. Third, any multi-step calculation is verified by re-summing its components, for example confirming that LTM EPS (the sum of the latest four quarters' earnings per share) matches its 4 quarterly values. Fourth, verbatim quotes in `transcript-extracts.txt` must be exact copy-pastes, not paraphrases. Her own review still applies, since the plugin's README warns, "Always verify outputs generated by an LLM for correctness."